cURL requests to the Claude API need the access token from an `ant` CLI sign-in supplied explicitly, as a bearer token in the `Authorization` header of each request. Because the token is short-lived, fetch it at request time with `-H "Authorization: Bearer $(ant auth print-credentials --access-token)"`. An expired or nearly expired token gets renewed first whenever `ant auth print-credentials` runs. Should it warn that renewal failed, sign in once more with `ant auth login`.